**We triage tickets by hand each morning. Can Claude take that over on a timer?**

*I've run agents interactively with Claude Managed Agents, but someone always has to start the session. I'd like triage finished before the team logs in.*

That's the job of a scheduled deployment, a beta feature of Claude Managed Agents that requires the `managed-agents-2026-04-01` header. You attach a recurring cron schedule to an agent, and whenever the schedule fires, a new session is created autonomously, with nobody starting it. Each firing gets a session of its own. The feature suits any work that repeats on a predictable cadence: nightly triage like yours, weekly compliance scans, or hourly monitors.